To get customer, order and event data into a customer context platform, Claude needs a link to where the data lives and a mapping for its columns. The link can point at a warehouse, cloud storage, a SaaS source or a hosted CSV; in Faraday it is called a Connection. The mapping, which turns source columns into per-person Traits and event Streams, is called a Dataset. Claude wires up both through the Faraday connector in the Claude marketplace.